**Q: Search snippets get cut off mid-thought. Which Claude API tool brings back the entire page?**

That's the web fetch tool. It pulls a page's complete content, which lets Claude cite specific passages. Declare it together with web search so that search finds the URLs and fetch retrieves the text:

```json
{
  "tools": [
    { "type": "web_search_20260209", "name": "web_search" },
    { "type": "web_fetch_20260209", "name": "web_fetch" }
  ]
}
```

The pairing is useful when the answer lives in long-form content that a snippet can't fully capture, such as documentation pages, articles and specifications.